Tomasz, a game developer, picked a plugin in Claude Code's `/plugin` menu, and the install failed while git was cloning. The summary gave him a single line of git's output, too little to diagnose anything. He was about to clone the repository by hand just to read the rest.

That isn't necessary. In the `/plugin` failure summary, some reasons, such as git's output after a failed clone, show only their first line. When a reason was cut short, the summary ends with this hint:

```text
Installing a plugin from its details (Enter) in /plugin shows its full error.
```

To get the complete text, Tomasz follows three steps in his Claude Code session:

1. Run `/plugin`.
2. Select the plugin on the **Discover** tab.
3. Press **Enter** to install it from its details.

If the install fails there, the details view shows the whole error.